Print jobs at a sign-making shop are submitted by Claude through a tool. The developer assumes a turn that ended badly will never reach the printer, and the lockfile shows an `@anthropic-ai/sdk` version older than 0.121.0.

That assumption is unsafe there. Releases before 0.121.0 run such a turn's tools anyway. After each turn of a streaming TypeScript tool runner (`client.beta.messages.toolRunner` with `stream: true`), the loop should fetch the finished message and inspect `stop_reason`, the field that says why the turn ended. The cases include `max_tokens` with a `tool_use` block, `refusal`, and `schema_enforcement_failed`.

```typescript
const message = await messageStream.finalMessage();
const hasToolUse = message.content.some((b) => b.type === "tool_use");
if (message.stop_reason === "refusal") break;
if (hasToolUse && message.stop_reason === "max_tokens") {
  throw new TruncatedToolInput("tool input cut off");
}
if ((message.stop_reason as string) === "schema_enforcement_failed") {
  throw new TruncatedToolInput("output never matched the schema");
}
```

`messageStream` comes from the outer loop, and `TruncatedToolInput` is the app's own error class, which is not retried.